Narrowing Anthropic's Compliance API Activity Feed to Security posture activities, oldest first and from a chosen start time, takes three query parameters on `GET https://api.anthropic.com/v1/compliance/activities`. Oldest-first ordering comes from `order=asc`. The lower time bound, meaning the earliest `created_at` that the request reads, goes in `created_at.gte`. Leaving out every other kind of activity is the work of the type filter:

```text
activity_types[]=org_security_control_attestation_updated
```